`anthropic.RateLimitError` is the exception that the Anthropic Python SDK raises when a Claude API request is rate limited. It exposes the HTTP response as `e.response`, and the `retry-after` header there gives the wait time in seconds. The code below falls back to `"60"` when the header is absent and converts the value to an integer.

```python
try:
    response = client.messages.create(...)
except anthropic.RateLimitError as e:
    retry_after = int(e.response.headers.get("retry-after", "60"))
    print(f"Rate limited. Retry after {retry_after}s.")
```